For three days Hana has been reworking one part of a merchant assistant for a ceramics seller, and after each edit she wants to know whether she helped or hurt it. The commerce-evals skill, from the commerce-builder plugin in the anthropics/commerce-agents repository, covers this occasion in its run pattern. While one flow of a commerce agent is being changed, what runs is that flow's targeted set.

The deciding signal is the failure set, meaning the cases that failed in the run. Hana reads it beside the failure set of the previous run, which serves as the baseline. She can then see which cases began failing and which stopped. The skill prefers this comparison because a topline score moving a point between live runs is noise. When her work merges, a different row of the pattern applies, and the regression set runs.